**Reference card: `max_tokens` by SDK for cached, resumable turns on Google-managed Claude**

*Scope: Resumable Messages (beta, header `resumption-2026-10-08`) used together with prompt caching on Claude Models on Google Cloud (Google managed).*

A turn under Resumable Messages can span several requests: an initial one and one or more resuming requests that send a resumption token. Normally `max_tokens` is one of the fields that a resuming request may change. With prompt caching on this platform, a client follows one of two rules:

- **Fixed value:** send an identical `max_tokens` in each request of the turn.
- **Field order:** write `messages` earlier in the body than `resumption`, and earlier than any other top-level field whose value changes during the turn.

| SDK | How the setting is spelled | Rule with prompt caching |
|---|---|---|
| Python | `max_tokens` | Fixed value |
| Go | `MaxTokens` | Fixed value |
| Java | `.maxTokens()` | Fixed value |
| PHP | `maxTokens` | Fixed value |
| C# | `MaxTokens` | Field order |

Notes on the table:

1. Exactly four SDKs use the fixed value: Python, Go, Java, and PHP. For them it is a substitute for arranging fields, so there is no need to do both.
2. C# shares the spelling `MaxTokens` with Go, but it is not one of the four, so the general ordering rule applies to it.
3. The ordering rule covers every request body, including the first request of the turn as well as the resuming ones.
4. Changing top-level fields can include `max_tokens`, `stream`, `server_timeout_minutes`, and `service_tier`. Whichever of them varies goes after `messages`.
5. Both rules are conditional on prompt caching. They are stated for the Google managed offering, not for Claude Models on Google Cloud (Anthropic managed).